**Exercise set: reading the Claude cost endpoint**

These problems use `GET /v1/organizations/analytics/cost` from the Usage and Cost Analytics API. The figures are made up for practice.

**Problem 1.** A read grouped by `model`, `cost_type` and `token_type` returns three rows whose `amount` values are 42000, 9500 and 18500. What was spent?

*Solution.* The sum is 70000. Since `amount` is denominated in cents, that is $700, not $70,000. Summing `amount` over rows grouped this way produces the dollar profile.

**Problem 2.** A manager asks how the money divides between cached and uncached input. Which grouping supplies the answer?

*Solution.* `group_by[]=token_type`. It expresses the prompt cache split in money.

**Problem 3.** An agent searches the web and runs code. Where do those charges show up?

*Solution.* Group by `cost_type`. The values `web_search` and `code_execution` get their own rows, as does `session_usage`.

**Problem 4.** Before proposing batch processing as a saving, you want to know how much spend is batched already. Write the read.

*Solution.* Add `service_tier` to the dimensions:

```
GET /v1/organizations/analytics/cost
  ?group_by[]=model
  &group_by[]=cost_type
  &group_by[]=token_type
  &group_by[]=service_tier
```

**Problem 5.** Would the read in Problem 4 serve a Claude Enterprise organization?

*Solution.* No. Such an organization has no service tier split, so the batch-share read does not apply to it.